**No Admin API key needed for analytics on Google Cloud**

Token counts and USD cost are both available to organizations on Claude Models on Google Cloud (Anthropic managed), and Google Cloud credentials authenticate the calls rather than an Admin API key. A reporting job sends them to the organization-level base URL. Access is checked per endpoint of the Usage and Cost Analytics API (beta), so a job that reads both needs two IAM permissions: `usageAnalytics.list` for `/usage` and `costAnalytics.list` for `/cost`.